**`jobs.insert` in BigQuery**

`jobs.insert` submits a job to BigQuery asynchronously. It is called with `POST /projects/{p}/jobs`, where `{p}` is the project, and its body has two parts: a `configuration` object that describes the job and a `jobReference` object with `projectId`, `jobId` and `location`. According to the bigquery-api skill in Anthropic's claude-tag-plugins repository, supplying `jobId` makes the insert idempotent.

```
{"configuration":{...},"jobReference":{"projectId","jobId","location"}}
```